**Decision Guide: Drug, Biologic or Device in the NIH/FDA Template**

Anthropic's clinical-trial-protocol skill (anthropics/healthcare repository) supports both drugs, under the Investigational New Drug (IND) pathway, and medical devices, under the Investigational Device Exemption (IDE) pathway. In its bundled NIH/FDA protocol template, some entries depend on the kind of intervention and others do not.

**If the intervention is a drug or biologic,** the Description of Study Intervention in the Synopsis (Section 1.1) gives the dose and the route of administration.

**If it is a device,** that same field describes each important component, ingredient and property, along with the principle of operation of the device.

**When choosing a Phase,** the options are 2, 3 or N/A. The template notes that phase applies to drugs and biologics.

**If the author picks the first example Statement of Compliance,** the text cites International Conference on Harmonisation Good Clinical Practice (ICH GCP) and the parts of the US Code of Federal Regulations (CFR) applicable to clinical studies: 45 CFR Part 46, 21 CFR Part 50, 21 CFR Part 56, 21 CFR Part 312, and/or 21 CFR Part 812. The template's preface identifies Part 312 as the IND regulation and Part 812 as the IDE regulation. This statement also declares that NIH-funded investigators and site staff responsible for conducting, managing or overseeing NIH-funded trials have completed Human Subjects Protection and ICH GCP Training.

**Whatever the intervention,** Study Population specifies sample size, gender, age, demographic group, general health status and geographic location. The brief description of sites indicates only their general number and whether sites outside the United States are intended.